At month's end, a finance controller at a manufacturing company reconciles a stack of vendor invoices. Engineering wants to start using an AI model, and she asks two things: will this add another invoice, and will the spending help meet the amount the company has already committed to spend with Amazon's cloud?

Claude Platform on AWS, Anthropic's Claude API option with AWS-native authentication and billing, answers both. It is billed by AWS on one AWS invoice, and the charges count against the customer's AWS commitment. The engineering lead gets something as well: Anthropic describes native AWS integration for IAM and auditing. IAM is AWS's identity and access management, which governs who may use what, so access to Claude and the audit of that access are handled through AWS.